Which release of the Anthropic Go SDK an application installs determines how its Claude API requests are versioned. What counts is the major version, because the SDK's requests go out under the version of the API that was current on that major version's release. This value, used by all Claude API requests, is the API version, and `2026-10-21` is the one first used by Go SDK 2.0.0.